**Why adding a workspace can stop its spans**

A workspace's spans can stop reaching a Claude API telemetry destination right after the workspace is added to that destination's workspace list. That result is expected when the list is an exclusion list, because an entry there removes the workspace from coverage. On an inclusion list the effect runs the other way, and spans from the added workspace begin arriving. The two modes are called `exclude` and `include`, and the Add a Telemetry Destination Workspace endpoint serves both of them.